**Telling the Claude API which Workspace to retrieve**

To say which Workspace a lookup should return, a caller writes that Workspace's ID into the URL path, directly after `/v1/organizations/workspaces/`. An ID such as `wrkspc_01AbCdEfGhJkLmNpQrStUvWx` produces this request:

```
GET /v1/organizations/workspaces/wrkspc_01AbCdEfGhJkLmNpQrStUvWx
```

That last segment is the string path parameter named `workspace_id`. The beta Get Workspace endpoint of the Claude API defines no other path parameter besides it.